Turning compliance access on and reading activity are separate IAM permissions on Claude Platform on AWS. A principal that reads the Compliance API's Activity Feed with AWS credentials needs `ListComplianceActivities`. A principal that enables the Compliance API needs `UpdateComplianceSettings` on `Resource: "*"`. To enable it from code rather than from the Claude Console's Compliance page, that principal uses its AWS credentials to call Update Compliance Settings.